Monthly API credits are credits for the Claude API that come with three Claude plans: Max, Ultra, and Team. They are included each month as part of the plan, and the API usage is never charged to the Claude plan. On Team plans, the credits for all seats are combined into a single monthly balance with a $500 cap.